**I uploaded a PDF with the Python SDK and got an object back. How do I get Claude to read it now?**

The object returned by the Claude Files API upload has an `id`. Put that value in the `file_id` field of a content block inside your user message, and send the message through the Messages API. For a PDF, the block is a `document` whose `source` has the type `file`:

```python
file_id = uploaded.id  # result of client.files.upload(...)

response = client.messages.create(
    model="claude-opus-5-6",
    max_tokens=1024,
    messages=[
        {
            "role": "user",
            "content": [
                {"type": "text", "text": "Please summarize this document for me."},
                {
                    "type": "document",
                    "source": {"type": "file", "file_id": file_id},
                },
            ],
        }
    ],
)
print(response)
```

Your instruction travels in its own `text` block next to the reference, and later requests can reuse the same ID without uploading the PDF again.